**`linked_organization_spend_limit_reached` at $50 USD**

When `linked_organization_spend_limit_reached` (`402`) appears at $50 USD of spend for an app that isn't live, the usual advice to raise the spend cap doesn't apply. Claude Platform linked billing (beta) doesn't let a customer's cap for such an app exceed $50 USD. The Claude API goes on refusing requests billed to that customer until the next month begins, measured in UTC.